**Architecture decision record: platform for a service that depends on SDK middleware**

**Context.** Our request annotation and logging are written as Anthropic SDK middleware, meaning code that the SDK runs around each HTTP request and response. The service calls the Messages API today, and a second component will call Managed Agents. We need middleware support for both.

**Findings.** Support status is set per API. For the Messages API, middleware is Available with all models on each supported platform. For Managed Agents it is in Beta. The platforms fall into two groups.

- *Messages API (Available) and Managed Agents (Beta), all models:* Claude API, Claude Platform on AWS, Claude Models on Google Cloud (Anthropic managed).
- *Messages API only (Available, all models):* Amazon Bedrock, Amazon Bedrock (bedrock-runtime), Claude Models on Google Cloud (Google managed), Microsoft Foundry.

Similar names appear in both groups. The Anthropic-managed Google Cloud offering has a Managed Agents entry for middleware and the Google-managed one does not. Likewise, Claude Platform on AWS has the entry while neither Bedrock variant does.

**Decision.** The agent component runs on Claude Platform on AWS. The existing Messages API component can stay on Amazon Bedrock, where its middleware is already Available.

**Consequences.** The agent component relies on beta support. Its middleware fires on calls from our SDK client to the Managed Agents API and nothing deeper. Model calls that the agent issues inside its loop do not pass through it, so our middleware logs must not be read as a record of those calls.